Lena's invoicing tool spends a minute crunching ledgers, then asks the accountant which client to bill. It throws away its saved state 90 seconds after asking. Some accountants lose the prompt almost immediately, and others answer at two minutes and get an "expired" error from her server.

The prompt is an MCP elicitation request, which a remote MCP server sends to get input during a tool call. In Claude chat conversations, on specification version 2026-07-28, the time limit may apply to each answer, to the whole tool call from its start, or both, and the server can't tell which applies.

Two changes follow. Lena should send her request early in the call, before the ledger work, so that a whole-call limit leaves time to answer. She should also accept an answer and its `requestState` for at least four minutes after she sends the request.